**Q: Our support bot runs on the Claude API, and when a customer comes back a week later it has no idea what they asked before. Is there something built in for this?**

There is: the memory tool, which persists state across conversations. It suits any long-running agent that needs to remember prior sessions. A support agent recalling a customer's earlier issues is one example, and a project assistant tracking decisions made last week is another. Declare it like this:

```json
{
  "tools": [{ "type": "memory_20250818", "name": "memory" }]
}
```

Your other tools go alongside `memory` in that same `tools` array. Memory holds the state between sessions, and the remaining tools carry on doing the actual work.